# Decision guide: which credentials does a Claude Code job in GitLab need?

Claude Code for GitLab CI/CD (in beta, maintained by GitLab) works with three providers. The provider decides which variables the job needs and where to look when authentication fails.

| Provider | `ANTHROPIC_API_KEY` | Other environment |
|---|---|---|
| Claude API | Required | Not provider-specific |
| Amazon Bedrock | Not used | Variables such as `AWS_REGION` |
| Google Cloud's Agent Platform | Not used | Project and region variables |

**If the job uses the Claude API,** store `ANTHROPIC_API_KEY` as a masked CI/CD variable. An authentication error on this path points to the key, so confirm that it is valid and unexpired.

**If the job uses Amazon Bedrock or Google Cloud's Agent Platform,** adding an Anthropic key fixes nothing, because these providers don't use it. Go through this list after an authentication error:

- the OIDC or Workload Identity Federation (WIF) configuration, which lets the job authenticate without long-lived keys
- role impersonation
- secret names
- the region, and the availability of the model

**If there is no error, only silence,** the variables are still a suspect. When Claude doesn't respond to `@claude` commands, the cause can be a missing `ANTHROPIC_API_KEY` or missing cloud provider variables. Verify that the set matching your provider is present in the project's CI/CD variables.

Whichever provider you choose, API keys and cloud credentials must never be committed to the repository.